The `seo-ai-visibility` skill's catalog refresh, in Anthropic's Small Business plugin, tells Claude to read the shared voice profile before rewriting listings, because product copy carries the store's voice as much as email does. A rewritten title says what the product is and then gives the distinguishing detail, with brand, model, size and material where a buyer cares about them. Bare SKUs and keyword stuffing are both avoided, as its examples show:

```
Bad:   HVAC-FLT-2025-B
Bad:   Best Premium High Quality Air Filter Furnace AC HVAC MERV 13 Cheap
Good:  MERV 13 Pleated Furnace Filter — 20x25x1, 6-Pack
```